**`Sandbox mask files left behind at write-deny paths`**

This Claude Code warning appears in `claude doctor` and `/status` and lists mask files. A mask file is a 0-byte, read-only placeholder sitting at a path where the sandbox denies writes. The warning occurs on Linux and WSL2 when sandboxing is enabled and filesystem isolation is on. In `claude doctor`, its first line looks like this:

```text
- Sandbox mask files left behind at write-deny paths: /home/you/project/.claude/settings.local.json
```